Subdomains need no separate entry when an operator of self-hosted Claude Managed Agents restricts agents to certain sites. Listing example.com, for instance, also permits docs.example.com, while domains that the list doesn't cover stay out of reach for all agents on the server. Search queries are the exception to this confinement, since each one still goes to the search service. The setting that holds the list is `web_tools.allowed_domains`.